validate-frontmatter.sh, the example script in the command-development skill's testing guide (Anthropic's plugin-dev plugin), measures the length of a Claude Code slash command's `description` frontmatter field. When the length exceeds 80 characters it prints a warning rather than an error, and the script does not exit. The warning text recommends a shorter target of under 60 characters.

```bash
if [ "$LENGTH" -gt 80 ]; then
  echo "WARNING: Description length $LENGTH (recommend < 60 chars)"
else
  echo "✓ Description length acceptable: $LENGTH chars"
fi
```